A product analyst has her test questions and answers in a spreadsheet and needs to know what shape the testing script expects. She is preparing to evaluate a project-tracking MCP server, a tool server that a language model uses to answer questions.

The evaluation harness in Anthropic's mcp-builder skill reads XML files. An `<evaluation>` element sits at the root and holds `<qa_pair>` elements, one per test item. Each `<qa_pair>` contains a `<question>` and an `<answer>`:

```xml
<evaluation>
   <qa_pair>
      <question>Find the project created in Q2 2024 with the highest number of completed tasks. What is the project name?</question>
      <answer>Website Redesign</answer>
   </qa_pair>
</evaluation>
```

She turns each spreadsheet row into its own `<qa_pair>` inside the single `<evaluation>` root.